`display_name` holds an Agent Skill's label in the current Claude Skills API, used when the `skills-2025-10-02` beta header is absent. It accepts up to 255 characters and has no uniqueness requirement. If you leave it out, the API derives it from the `name` in the Skill's `SKILL.md`. Its beta counterpart, `display_title`, is stricter on both counts: at most 64 characters, and unique within the workspace.